**`getCrm…` and `bulkImport…` operation IDs (Zoom Revenue Accelerator API)**

`getCrmAccounts`, `getCrmContacts`, `getCrmDeals` and `getCrmLeads` are operation IDs, the names that Zoom's OpenAPI document gives to individual endpoint operations, and these four read CRM data in the Zoom Revenue Accelerator API. Their counterparts `bulkImportAccounts`, `bulkImportContacts`, `bulkImportDeals` and `bulkImportLeads` perform bulk imports of the same record types. All eight are listed under the CRM tag in the Revenue Accelerator reference of the partner-built Zoom plugin in anthropics/knowledge-work-plugins.